**Decision guide: prompt, pre-built Agent Skill, or custom Skill?**

Developers working with Claude can deliver guidance in a prompt or in an Agent Skill, a reusable filesystem-based resource that supplies workflows, context and best practices for a domain. These questions sort out which fits.

*Is the instruction needed only once?* Write a prompt. Prompts are conversation-level instructions meant for one-off tasks.

*Do you keep pasting the same guidance into new conversations?* Move it into a Skill. Skills load on demand, so you create the guidance once and Claude applies it automatically afterwards.

*Is the job a common document task?* Look first at what Anthropic already provides. Pre-built Agent Skills exist for PowerPoint, Excel, Word and PDF, and you can use them on claude.ai, the Claude API and some cloud platforms.

*Does the job depend on knowledge specific to your field or organization?* Build a custom Skill, which is the vehicle for domain expertise and organizational knowledge and turns a general-purpose agent into a specialist. Create it in Claude Code, upload it through the Skills API, or add it in claude.ai settings.

*Does the task have several steps spanning different kinds of expertise?* Combine Skills. Composing capabilities for complex, multistep work is one of their key benefits, alongside specialization and reduced repetition.

Choosing between pre-built and custom does not change how a Skill gets used. In both cases, Claude uses an available Skill on its own when the request makes it relevant.